`Error creating worktree: Failed to fetch PR/MR #<number>` is the message Claude Code exits with when the fetch for a pull request or merge request passed to `--worktree` would need interactive input. That fetch never waits on your terminal, so it fails if git or ssh would ask for a password, a key passphrase, or confirmation of a new SSH host. A key held by `ssh-agent` still works. Load your key there, and run `git fetch` once by hand to record a new host, before starting.